Holding a Claude Code session to 200K of context, on a model whose native window is 1M, is done by auto-compaction, and a warning is shown at startup when auto-compaction isn't keeping the session to that size. Since Claude Code 2.1.223 the limit covers all Claude models with a native 1M window rather than just a fixed list. The switch that controls this behavior is `CLAUDE_CODE_DISABLE_1M_CONTEXT`.